An online magazine about vintage computers credits its AI-drafted sidebars with a byline such as "Drafted by `claude-opus-5-5`". The editor's tool assumes one model per sidebar and stamps the name at the top before the stream finishes.

That assumption breaks under server-side fallback, the Claude API beta (header `server-side-fallback-2026-07-01`) that retries a refused request on another model inside the same call. In a stream, the second model can take over after text has already arrived, so a single response can hold text from more than one model.

Any app that labels or logs authorship should watch for the `fallback` content block, which marks the point of handover. It arrives in a `content_block_start` event, with `from.model` naming the model handing off and `to.model` naming the one taking over. The tool can place a marker there and credit the passages on each side separately.